Single sign-on to an LLM gateway from Claude Desktop on third-party (3P) needs `inferenceGatewayOidc` to be present as one value holding valid JSON. Splitting it into separate dotted keys, leaving it out, or breaking the JSON stops the app from reading it. Such mistakes are almost always what lies behind the sign-in page message `This server isn’t set up for sign-in`. To get a well-formed value, copy the `.mobileconfig` example for the single sign-on configuration keys or export again from the app's configuration window.